**Q: Does lead-finder check whether the companies it lists are still in business?**

The lead-finder skill in Anthropic's Small Business plugin tells Claude to do exactly that. Directories go stale, so taking something like an association roster at face value is listed as a mistake. Claude is instructed to confirm that each company still exists and still looks active before it goes on the prospect list. The skill's gotchas file explains the stakes: after three bounced calls in a row the owner abandons the list, regardless of how good rows 4 through 47 are. It describes the check as quick and says it protects the first ten rows, which are the only ones that get a chance to earn the owner's trust.